**Decision guide: which worker can serve your custom tools?**

Claude Managed Agents (beta) lets a worker in your self-hosted sandbox run custom tools, meaning tools implemented by your own code. Not every kind of worker can do it, so settle the following questions first.

*Are you planning to use the `ant` CLI worker?* It offers no mechanism for registering a custom tool implementation. Among the prebuilt workers, the SDK worker is the one you need.

*Which language is the worker written in?* The SDK worker class, `EnvironmentWorker`, ships in three SDKs only: Python, TypeScript and Go. You give it your tool together with the built-in toolset through a factory, which is named `tools`, or `ToolsFunc` in the Go SDK.

*Does each session get its own sandbox?* In that arrangement, called the sandbox-per-session pattern, the SDK worker has to be run inside the sandbox to serve custom tools.

*Are you on Claude Models on Google Cloud (Anthropic managed)?* There you write the worker yourself. It authenticates with Google Cloud credentials rather than the environment key, and it should deliver the result of every custom tool as a `user.custom_tool_result` event.

*Who handles permission outcomes?* Each custom tool call has a permission outcome. The SDK worker acts on it in the SDK versions listed as supporting that behavior, so confirm that your version is among them. A worker of your own needs to act on the outcome too.